**Decision guide: how the commercial-legal customize skill handles a request**

Users of the commercial-legal plugin in Anthropic's claude-for-legal repository adjust their practice profile, the stored record of their contracting positions and preferences, with `/commercial-legal:customize`. Phrases such as "edit my playbook", "tune my config", "update my profile", "change my [thing]" and "customize" signal that the skill applies. What it tells Claude to do next depends on the situation.

**If setup is unfinished.** Claude begins by reading `~/.claude/plugins/config/claude-for-legal/commercial-legal/CLAUDE.md` and, one level up, `~/.claude/plugins/config/claude-for-legal/company-profile.md`. Should the plugin config be absent or still contain `[PLACEHOLDER]` values, the prescribed reply is: "You haven't run setup yet. Run `/commercial-legal:cold-start-interview` first — customize is for adjusting a profile you already have."

**If the change concerns the company itself.** Company name, industry, jurisdictions, practice setting and stage belong to the shared profile. Claude is to write them to `company-profile.md` and tell the user that all 12 plugins are affected.

**If the user wants something removed.** Deleting a section is not allowed. The item becomes `[Not configured]`, and Claude is to explain how the plugin's behavior is affected.

**If the user wants a guardrail turned off.** Examples are skipping the privilege header, dropping the `[review]` flag, or stripping `[verify]` tags. Claude is to say what the guardrail protects against and check that the user grasps the trade-off. According to the skill, the `[review]` flag, source attribution tags and the `[verify]` tags on cited statutes are load-bearing and should not be removed.